**How long Claude Code retries when the API returns no headers**

If the API sends back no response headers, Claude Code retries. That retry used to wait a further 3 minutes. On September 4, 2026, Claude Code 2.1.261 replaced the fixed wait with a limit of 10 minutes by default and reworded the related messages to tell the user what to change. The limit is taken from `API_TIMEOUT_MS`.